A logistics company runs its shipment-tracking servers behind a corporate proxy that decrypts and re-signs outbound HTTPS. An engineer connecting those servers to Claude Enterprise plans to put the company's root certificate into every container, just to be safe.

MCP tunnels in Claude Enterprise call for a narrower approach. When a forward proxy intercepts TLS, any tunnel image whose connections it inspects must trust the proxy's certificate authority (CA). The engineer provides that trust by building a new image from the published one with the CA added.

That trust has a cost: it lets the forward proxy read tunnel tokens. The engineer should first choose between exempting the tunnel client and inspecting all connections, then build only the images that this choice needs. Depending on whether the install uses a setup token, that means both images, one image, or none.